**Design note: growing a support agent on the Claude API without breaking its cache**

**Situation.** Our support agent has a large catalog of tools, though a typical request touches only a few. It also has task-specific playbooks and a simple ticket-tagging step that a cheaper model could handle. We use prompt caching, which reuses a matching prompt prefix, and want to keep it effective across a session.

**Tools.** We considered having the harness add and remove tools each turn. We rejected this because changing the tool set mid-session invalidates the cache. We also do not want every schema in context from the start. Tool search meets both needs: Claude searches the catalog and loads only the schemas relevant to the request, and those schemas are appended, so the existing prefix is preserved.

**Playbooks.** These become Skills, which do for instructions what tool search does for schemas. Both hold the fixed context down and fetch detail on demand. Each playbook gets a folder with a `SKILL.md`; its description is present by default, and the full text is read when needed.

**Ticket tagging.** Switching the session to the cheaper model would invalidate the cache. The main loop therefore stays on one model, and a subagent using the cheaper model performs the tagging. If we move to Managed Agents, the equivalent is a `multiagent` roster entry.

| Need | Rejected option | Chosen option |
| --- | --- | --- |
| Varying tools | Swap the tool list | Tool search |
| Many playbooks | Keep all text in context | Skills |
| Cheaper sub-task | Switch models | Subagent |